The rollout ticket for a podcast show-notes generator is marked blocked, with the comment "no encryption key of our own yet". The team wants its network clients' Claude safety data stored in a bucket and assumes a key must come first.

In Enterprise Frontier Safeguards (EFS), a customer-managed key is optional. Where one exists, it encrypts the data of the workspace that has EFS on. Which key applies depends on who holds the key and bucket. If the show-notes company holds them, its EFS workspace uses the company's key, if it has one. If a podcast network holds them, that network's linked workspace uses the network's key, if it has one. The missing key therefore doesn't block the ticket, though Anthropic's approval does matter: a company needs it to offer EFS, and the offering is in beta.